`anthropic_api_key` and `claude_code_oauth_token` are the static credential inputs of Claude Code Action, and neither should be set in a step that also carries the Workload Identity Federation inputs such as `anthropic_federation_rule_id`. When both kinds are present, the static credential takes precedence. The action then does not use federation, the exchange of a GitHub OIDC token for a short-lived Anthropic access token.